The deployment checklist for a public library's book-recommendation service has a blank line reading "turn on token issuing in Google Cloud." The service runs on Cloud Run and is about to call the Claude API using its Google identity.

No such switch needs flipping. Google issues identity tokens automatically to any workload that has a service account attached. For Workload Identity Federation (WIF), where that token is exchanged for a short-lived Claude API access token, the single Google-side step on Cloud Run, Cloud Functions, App Engine, or Compute Engine is attaching a dedicated service account:

```bash
gcloud run deploy my-service \
  --service-account inference-worker@my-project.iam.gserviceaccount.com
```

The account should be user-managed rather than the Compute Engine default. After deployment, the metadata server returns a signed token on demand. Google Kubernetes Engine differs slightly, since it involves enabling GKE Workload Identity and annotating a Kubernetes service account.